An operations lead at a mail-order tea company is making a checklist. She wants one AI assistant to help with her catalog, billing, customer complaints about charges, parcels in transit and monthly tea clubs, and she needs to know how many of those jobs a single payments connection could touch.

The PayPal MCP server, listed in the Claude marketplace as the PayPal connector, names its tools, and they fall into eight areas: products, disputes, invoices, orders, refunds, transactions, shipment tracking and subscriptions. Her checklist maps onto them. The catalog matches tools such as `create_product`, billing matches `create_invoice`, complaints about charges match `list_disputes`, parcels match `get_shipment_tracking`, and the monthly clubs match `create_subscription`. The remaining areas appear through `create_order`, `create_refund` and `list_transaction`. The listing describes the server as enabling AI agents to interact with the PayPal platform.